**Fountain Agent Studio**

Fountain Agent Studio is the part of Fountain's frontline workforce management platform where customers build and test their own bespoke agents. Anthropic's case study on Fountain says customers can use any Claude model for this. Claude models run inside these customer-generated agents, and users can build additional agentic capabilities with Sonnet and Opus.